An equipment-rental company has a C# help desk that answers questions about a generator's PDF manual. The developer wants to hand the manual to Claude Platform, get back a short handle, and keep that handle in the product database next to the generator's record.

The Claude Files API fits, because an upload returns an ID that messages can reference. With the Anthropic C# SDK (12.41.0 or later, no beta header), the upload goes through `client.Files.Upload`:

```csharp
using System.IO;
using Anthropic;
using Anthropic.Core;
using Anthropic.Models.Files;

AnthropicClient client = new();

FileMetadata meta = await client.Files.Upload(new FileUploadParams
{
    File = new BinaryContent
    {
        Stream = File.OpenRead("doc.pdf"),
        FileName = "doc.pdf",
        ContentType = new("application/pdf"),
    },
});
```

The call returns a `FileMetadata` object describing the stored file. Its `meta.ID` value is the handle to save in the database.